**Architecture of the Kubernetes tier in the Claude Agent SDK hosting cookbook**

The Claude Agent SDK hosting cookbook, part of the GitHub repository anthropics/claude-cookbooks, deploys one research agent through three tiers: local Docker, Modal and Kubernetes. Tier 3, the Kubernetes tier, runs the same agent image that Tier 1 builds from `hosting/Dockerfile`. What differs is the machinery around that image. In place of a single container or a Modal sandbox, a gateway gives each session its own pod (a pod is the unit in which the cluster runs the agent container), and the cluster enforces what that pod can reach.

The gateway is a FastAPI service with three jobs. It creates agent pods on demand, it routes traffic for `/sessions/{id}/messages` to the correct pod, and it cleans pods up when their sessions go idle. Pod lifecycles are managed through the Kubernetes API.

Routing requires the gateway to know which pod is handling which session, and Redis holds that record. When a request arrives, the gateway looks up the session ID in Redis, finds the pod IP and sends the traffic there. Redis persists to disk, so the session-to-pod-IP mappings survive a restart of the gateway.

Outbound traffic is handled by a pair of components: an egress proxy and a NetworkPolicy. They exist because agents run arbitrary code. The NetworkPolicy blocks all outbound traffic from agent pods with two exceptions, the egress proxy on port 443 and DNS on port 53. Together the two components let agent pods reach `api.anthropic.com` and nothing else. An attempt to reach the internet, other services or other namespaces is dropped at the network level.